# Handover note: the repository for our Anthropic Terraform configuration

Mira, you're taking over the repository that manages our Claude Platform resources with the Anthropic Terraform provider. These are the points I'd want to know on the first day.

The file `.terraform.lock.hcl` is committed on purpose. The first `terraform init` chose the newest provider release and recorded it there, so your laptop, mine and the pipeline all run that release. It stays fixed until someone runs `terraform init -upgrade`.

If you add a module that uses the provider's resources or data sources, give that module its own `required_providers` block containing `source = "anthropics/anthropic"`. A module without that line sends Terraform looking for `hashicorp/anthropic`, and `terraform init` fails.

The research workspace still exists outside Terraform, and importing it is your first task. Any resource listed on the "How the Terraform provider behaves" page can be imported. The Terraform Registry reference page for each resource, under `anthropics/anthropic`, shows its import ID. The block has this shape, where `to` is the resource address and `id` is the import ID:

```hcl
import {
  to = anthropic_workspace.research
  id = "wrkspc_01AbCdEf23GhIj"
}
```

Have Terraform write the resource block next:

```bash
terraform plan -generate-config-out=generated.tf
```

Don't treat generated configuration as finished. When you move on to agents, skills, vault credentials and deployments, their secrets, skill files and URLs will be absent, and you add those in `generated.tf` yourself. Check the outcome with `terraform plan` before you finish the import with `terraform apply`.